**Built-in workers or my own: what does each involve?**

*New here. I'm choosing how tools get executed on a self-hosted Claude Managed Agents server and don't know how much I must build.*

Possibly nothing. A worker runs the agent's built-in tools, such as `bash`, for an environment. The quickstart stack creates an environment named `compose-sandbox` and runs its workers, and the Helm charts do the same with one named `default`. If those workers cover your needs, you have no worker setup to do.

For workers of your own, use the methods from self-hosted sandboxes: the `ant beta:worker` commands or SDK workers. One method doesn't carry over. Workers triggered by webhooks can't be used, because a self-hosted server sends no webhooks.